**Worked example: tests and release notes with Claude's async tools**

When Anthropic introduced async tools on December 9, 2026, for Claude Opus 4.8 and newer models, it illustrated them with one request containing two unrelated jobs: run a test suite that takes 20 minutes, and write release notes.

Without async tools, Claude waits for the result of every tool call before continuing, so the test run would hold up the notes. Async tools let the developer's application tell Claude that a result is coming later, which frees Claude to turn to other work. On a supported model, the example unfolds in this order:

1. The user asks Claude to run the 20-minute test suite and to write the release notes.
2. Claude calls the tool that runs the tests.
3. The application tells Claude that the tests are still running.
4. Claude moves on and writes the release notes while the tests run.
5. The tests finish, and the application sends Claude the results.
6. Claude can now look into any failures.

The application acts at two points in this sequence. It signals in step 3 that the result is pending, and it delivers the result in step 5.

Nothing about the test tool's definition has to change for this to work. Developers can keep their existing tool definitions, and they decide call by call which results to send later. In this example, the call chosen for later delivery is the long test run, and the release notes can be written during the wait because they are unrelated to the tests.